An event-catering platform lets planners tick boxes for the add-on packages Claude should use, such as menus, seating charts, and quotes. The form has no upper limit on ticks, and it makes planners fill in a version for every box.

Both choices need adjusting to match Agent Skills, the folders of instructions, scripts, and resources that the Messages API accepts in its `container` parameter. One request can include up to 20 Skills, so the form should stop at 20. Each entry requires `type` and `skill_id`. The `version` field is optional and exists to pin a specific version, so planners can leave it blank. These rules are the same for Anthropic's pre-built Skills and for custom ones. A minimal Python entry without a version:

```python
container={"skills": [{"type": "anthropic", "skill_id": "docx"}]}
```

The request also needs the code execution tool in `tools`.